Halfway through a long turn, a backend developer realizes Claude Code is editing the wrong module. She has already typed two corrections, but they are sitting in the queue while the work continues. Claude Code 2.1.275 added a send-now key for this moment. Pressing ctrl+enter, or the alternative sequence ctrl+x ctrl+s, interrupts the current turn and sends all queued messages at once, so both corrections go out together. The display also shows where each message stands: sent and queued messages appear in gray until the model receives them. While her corrections are still gray, she knows the model does not have them yet.